When data is slow, show content-shaped skeletons; when an action is predictable, update optimistically and revert if it fails; when a user clicks, answer with a pressed, busy or done state. Those behaviors are how one Claude marketplace skill describes making a web app feel responsive and alive. The skill is named smooth-ux, and it is the only skill that the Smooth UX plugin contains.